**Q: I work in IT procurement, and I'm curious: why was Canva comfortable with Claude for Work when the product was still so young?**

Canva judged that the product was designed for enterprises and that its direction matched the company's needs. In Anthropic's customer story, Samantha Garrett, who heads Canva's internal AI Solutions team within the IT Department, said, "We felt Claude was built enterprise-first, with all the features we truly care about." She acknowledged that it was very early days for Claude for Work. Even so, Garrett said, Canva was impressed by the roadmap and saw a product that would continue to evolve in ways that aligned with what Canva needed. The story calls this enterprise readiness a crucial factor.